Searching a recipe-publishing site's Ruby codebase for dated strings, a contractor finds `files-api-2025-04-14` attached to every request that sends a cookbook manuscript to Claude. Nobody remembers why it is there, and people have been copying it into new code out of habit.

That string is the beta header for the Files API, the Claude API feature for uploading files and referring to them by ID. The Files API is now out of beta, and older code should be migrated off the header. In the Anthropic Ruby SDK the replacement is `client.files`, which needs no beta header on SDK 1.64.0 or later. The contractor brings the SDK up to at least 1.64.0, moves the file calls to `client.files`, and drops the header.

```ruby
require "pathname"

file = client.files.upload(
  file: Anthropic::FilePart.new(Pathname("manuscript.pdf"), content_type: "application/pdf")
)
```